**Q: I wrapped `$.model.complete` in try/catch in my Claude Code mod to handle API errors, but the catch never fires and then `r.text` is missing. What am I doing wrong?**

You're expecting a rejection that doesn't come. A Claude API failure doesn't reject the `$.model.complete` call. The call returns a result, and `r.text` exists on it only when the model answered. Check `r.isAnswered` first, and read `r.reason` when it's `false`:

```javascript
const r = await $.model.complete({ model: 'haiku', prompt: e.args })
if (!r.isAnswered) {
  // r.reason says why there is no answer
  return { text: 'No answer' }
}
return { text: r.text.trim() }
```

Your try/catch still has a use. The call does reject for a request that Claude Code won't send, such as one to a model that your organization blocks.